Some agents built on Claude need a place to work as well as a task description. If the app hands its agent a workspace or container with each request, a list of prompts alone cannot drive the eval. Each example then pairs its prompt with the setting the agent operates in, given for instance as a path to a docker image. That pairing of prompt and environment forms the eval input for an agentic flow.